`IO.println()` and a class-free `void main()` belong to JDK 25 compact source files, the style of Anthropic's Java SDK examples. The SDK does not depend on them and supports Java 8 and later. For an earlier JDK, leave the Claude API calls untouched, print with `System.out.println(...)`, and wrap the body in `public static void main(String[] args)` within a class. Imports are omitted below.

```java
public class Main {
    public static void main(String[] args) {
        AnthropicClient client = AnthropicOkHttpClient.fromEnv();
        MessageCreateParams params = MessageCreateParams.builder()
            .maxTokens(1024L)
            .addUserMessage("Hello, Claude")
            .model(Model.CLAUDE_OPUS_5_6)
            .build();
        Message message = client.messages().create(params);
        message.content().forEach(contentBlock ->
            contentBlock.text().ifPresent(textBlock -> System.out.println(textBlock.text())));
    }
}
```